The earnings-preview skill in Anthropic's anthropics/financial-services repository gives Claude two ways to check expectations for a stock's move on earnings. It says historical earnings reactions help calibrate expectations, and it suggests searching for "[company] earnings reaction history", with the company's name in place of the bracket. It also says the options-implied move tells you what the market expects, and that this figure should be compared with the bull, base and bear scenarios built earlier in the workflow.